Lena tests a Claude Code plugin for a travel-booking team, and an agent stands in for the booking MCP server during tests. She likes the answers it gave today and has begun pasting them into a notes file so she can reuse them.

`claude plugin eval` (Claude Code v2.1.269 or later) already saves them. An agent mock is an agent that answers tool calls for a server, such as one defined in `_server.md`. Its answers from clean runs are written to `evals/results/<timestamp>/mock-recordings/`, together with an `ADOPT.txt` file.

Recordings that have been adopted live in `evals/mocks/.replay/<server>/`, and they are answered without a model call. That matters because model calls in an eval count against her plan's usage limits or her API bill. Lena should open `mock-recordings/` in the results of a clean run and read `ADOPT.txt` first.